A solo practitioner or small firm setting up Anthropic's ip-legal plugin receives a consult-based approval matrix, whereas in-house teams and midsize or large practices receive an approver chain. Which form applies is set by the practice setting the user gave in Part 0 of the onboarding interview, and Claude is instructed never to blend the two in one profile. This rule, called practice-setting branching, is part of the cold-start-interview skill in the claude-for-legal repository.